**Remote Control versus a connected computer**

Remote Control is the Claude Code feature for running a session on your own computer and accessing it from other devices, such as a phone or browser. It differs from connecting a computer to a cloud session. With a connected computer, the session keeps running in the cloud and uses a folder on your machine through Claude Desktop. Choose Remote Control when the session itself should run locally.